Allow or deny: those are the two answers a Go program gives when a Claude Managed Agents tool call is waiting for confirmation. The Anthropic Go SDK's beta API names each with a constant, `anthropic.BetaManagedAgentsUserToolConfirmationEventParamsResultAllow` for approval and `anthropic.BetaManagedAgentsUserToolConfirmationEventParamsResultDeny` for refusal. Whichever one is chosen goes into the `Result` field of the tool confirmation event.

```go
// current is the paused stream event; approved is your own decision
result := anthropic.BetaManagedAgentsUserToolConfirmationEventParamsResultDeny
if approved {
    result = anthropic.BetaManagedAgentsUserToolConfirmationEventParamsResultAllow
}
confirmation := &anthropic.BetaManagedAgentsUserToolConfirmationEventParams{
    ToolUseID: current.ID,
    Result:    result,
}
```